**Two outputs of the `incident-triage-runbook` skill compared**

The SRE agent in Anthropic's "Ship Your First Managed Agent" workshop (repository anthropics/cwc-workshops) reports through up to two channels when it follows the `incident-triage-runbook` skill: the reply it writes, and a findings file in JSON.

| | Reply | Findings file |
|---|---|---|
| When produced | As the write-up of a triage | Only if the agent was handed an incident id |
| Where | The agent's response | `/workspace/findings/<INCIDENT_ID>.json` |
| Root cause | Final line: "**Root cause:** `<sha>` — one sentence on the mechanism." | `root_cause` object with `ref` and `summary` |
| Evidence | Everything above the final line, kept short | `evidence` array, one fact per line |
| Purpose | A brief answer | Material from which the postmortem is built |

Both formats handle a cause that is not a deploy in the same way. In the reply, a component or upstream dependency like `stripe-api` or `db-primary` stands where the commit SHA would, still with one sentence of explanation. In the file, the placeholder for `ref` reads `<sha or component>`.

Length and detail are where they differ. The reply stays brief because the long account belongs in the postmortem document. The file has dedicated fields: `incident_id`, `service`, `title` (what users saw, in one line), `timeline` with `time` and `event`, `impact` with `metric`, `baseline`, `peak` and `unit`, `fix` for the immediate remediation, and `caused_by_incident`. Each `evidence` line must include the number or timestamp that proves it, while `ruled_out` lists what was checked, found not to be the cause, and why.